New objects keep landing in the Amazon S3 bucket that a 3D-printing service connected to its Claude Platform workspace through Enterprise Frontier Safeguards. The developer would like to match them to Anthropic's activity, yet the feed of Anthropic staff views never mentions the bucket.

The traffic is expected. With customer-owned storage, Anthropic's systems write Sealed Safety Data to your bucket and read it back to run automated safety monitoring.

The feed's silence is expected too. It holds `anthropic_access` events from Access Transparency, the record of someone at Anthropic viewing your data, and on Claude Platform there is currently no Access Transparency record for data in customer-owned storage. An empty Compliance API Activity Feed says nothing about that data.

The place to look is AWS CloudTrail in the service's own AWS account, where the developer can see what is recorded about Anthropic's calls to the bucket.